**Q: In the Zoom Cobrowse SDK, the support agent is role_type 1 and the customer is role_type 2, correct?**

It is the other way around. The zoom-cobrowse-sdk skill, part of the partner-built Zoom plugin in the GitHub repository anthropics/knowledge-work-plugins, describes a "two roles pattern" for collaborative browsing in which the customer uses `role_type=1` and the agent uses `role_type=2`. The skill explains this customer versus agent architecture in `concepts/two-roles-pattern.md`, which it lists among its foundational concepts. Its JWT Authentication guide, `concepts/jwt-authentication.md`, also covers `role_type`, together with token claims and the difference between the SDK Key and the API Key.